Changing the page size or adjusting a filter midway through a Claude Managed Agents (beta) list is allowed, and the existing cursor can still be sent in the `page` query parameter. For example, a first request can use `limit=10` and the follow-up can pair the returned `next_page` value with `limit=50`. Flipping the sort direction is the exception: the cursor encodes it, so the API answers 400. The parameter that has to stay constant is `order`.